Developers who expect to buy credits in advance before using Claude in Microsoft Foundry will find nothing of that kind to purchase. No balance exists to top up or track, and no committed quantity has to be agreed on. Usage is instead measured and billed in arrears through the Azure Marketplace, in a denomination named Claude Consumption Units (CCUs), which are not prepaid credits.